Two is the ceiling on queries that leave the main target in a late-round wave, and one is the ceiling on chain checks among them. The permitted detours are re-attacking a route that was set aside without being refuted and from which the main line does not descend, or checking one PROVED step that supports the chain and has had no separate check so far. These limits close the Escalation rule of `/math-proof:siege`, the math-proof plugin's skill, whose late waves concentrate on the missing statement.